List Telemetry Destination Workspaces is one of the Organization endpoints in the Claude API. A telemetry destination is an OpenTelemetry destination registered for the organization, and each one has a workspace list. This endpoint returns the workspaces on that list, ordered with the newest entry first. It uses the GET method, and its path names the destination through `destination_id`:

```
GET /v1/organizations/telemetry_destinations/{destination_id}/workspaces
```